**Q: Input tokens climb with every tool result in our Messages API loop. What are my options for bringing the cost down?**

Two techniques target this: prompt caching and programmatic tool calling. Both are ways to cut the cost of input tokens in tool use with the Messages API.

What you're seeing is a known pattern. Input tokens growing with every tool result is one of the common problems that appear once basic tool use works. The Claude Academy course "Tool use with the Messages API" teaches both techniques as part of making tool use cheaper to run. The course takes about 1.5 hours, uses the Python SDK in its code, and assumes you've already written the tool loop by hand at least once.